**Q: Which privacy laws come up when AI is used on clinical trial data?**

Anthropic's Enterprise AI Transformation Guide for Life Sciences names two privacy frameworks: GDPR in Europe and HIPAA in the United States. Its wording is conditional. When AI touches patient data in clinical trials or in real-world evidence, privacy frameworks "may apply," which means the guide does not claim that they govern every such use. The two are also offered as examples of what may apply, introduced with "including," and not as a complete list of the privacy rules a research organization could face.